Version 1 of the Anthropic Python SDK requires Python 3.10 or later; the minimum supported version was raised from 3.9. This is the only environment change that the upgrade from `0.x` calls for. Pydantic in particular needs no attention, since both Pydantic v1 and Pydantic v2 remain supported by v1 of the SDK.